Charts, logs and drafts that an agent wrote outside its repositories are unrecoverable from `/workspace` once the Docker Compose stack has removed the storage behind it, for example after the idle period of 7 days with no tool call waiting. The session's attached Git repositories reappear as new clones, and that is all. Self-hosted Claude Managed Agents treats any session that continues without its volume in this way.